**Q: Which security vendors are building Claude into their own products?**

In its Claude Security public beta announcement, Anthropic named six technology partners: CrowdStrike, Microsoft Security, Palo Alto Networks, SentinelOne, TrendAI and Wiz. Anthropic said these companies are embedding Claude Opus 4.7 into their tools, integrating its capabilities into the security platforms that enterprises already run. It introduced them as "technology partners, including" those six names. This route brings Opus 4.7 to cyber defenders through software that many enterprises already use, alongside Claude Security itself, which is Anthropic's own product for scanning code for vulnerabilities and generating proposed fixes.